**Loading many chunks into the keyword index at once**

A data engineer at a logistics firm has hundreds of document pieces, each with a generated note about its place in the full file. Her current loop sends them to Elasticsearch one at a time.

The Claude Cookbook guide "Enhancing RAG with contextual retrieval" (September 13, 2024) loads them together in the Python method `ElasticsearchBM25.index_documents`, part of its Contextual BM25 keyword search. It builds one action per chunk, with `_index` naming the target and `_source` holding the fields. The indexed `content` field is filled from the chunk's `original_content`. The method sends all actions with `bulk` and then refreshes the index.

```python
from elasticsearch.helpers import bulk

actions = [
    {
        "_index": self.index_name,
        "_source": {
            "content": doc["original_content"],
            "contextualized_content": doc["contextualized_content"],
            "doc_id": doc["doc_id"],
            "chunk_id": doc["chunk_id"],
            "original_index": doc["original_index"],
        },
    }
    for doc in documents
]
success, _ = bulk(self.es_client, actions)
self.es_client.indices.refresh(index=self.index_name)
```